Microsoft Purview sensitivity labels are not read from every kind of file. When a file belongs to a type that is skipped, the Compliance API marks this in the `claude_file_text_extracted` activity returned by GET `/v1/compliance/activities`: its `purview_sensitivity_labels` field holds the NotApplicable object, whose `type` is `"not_applicable"`. The same value is used whether files of that type are able to store a label or not, so it should not be read as evidence that the file is unlabeled.